The head of engineering at a startup has limited which models her staff can choose in Claude Code. Her next worry is the switches nobody chooses, such as when the tool moves to a backup model or steps up to a stronger one for planning.

The `availableModels` allowlist in managed or policy settings shapes most of the changes Claude Code makes on a user's behalf. In fallback model chains, entries outside the list are dropped. A plan-mode upgrade to an excluded model uses an allowed version or stays on the session's model. Automatic model fallback switches only to an allowed model or to the user's Default model.

Availability fallback on Amazon Bedrock, Google Cloud's Agent Platform and Microsoft Foundry is a separate case: it can leave a prefix-matched list unless `enforceAvailableModels` is also set in managed settings.